Values like `tickets:read` and `acme-prod` answer two different questions for an MCP server's authorization server under workload authorization grants, a Claude Managed Agents beta on the Claude API that's available by request. The first says what access is being requested. Multiple OAuth scopes are space-separated, the server has the final say on them, and requesting none leads to its default scope or a refusal. The second says which of your accounts is meant, needed only if the server requires it, usually when you hold several. On the `wag` credential they go in `scope` and `aud_tenant` respectively, both optional.